**Design Note: Sharing a Claude Cowork Plugin with a Team**

**Goal.** A marketing team wants every member to produce campaign briefs the same way in Claude Cowork, where Claude plans and carries out multi-step tasks on a person's files, folders, and apps.

**Approach.** One team member builds skills for the recurring brief-writing process. A skill teaches Claude the team's vocabulary, its steps, and the outputs it expects. The skills are then bundled into a plugin. An alternative is to install a plugin and customize it.

**Validation.** Each skill is validated with evals, tests of whether it does its job, before anyone relies on it. For this team, that check comes ahead of sharing, since colleagues will depend on the skill once they have it.

**Distribution.** The finished plugin goes out through the organization's marketplace, which is the route Cowork offers for sharing team plugins.

**Individual setup.** Every member sets up Cowork with a working folder, connectors, and a permission mode.

**Safety practice.** Cowork acts on a person's behalf, and for that reason safe-working habits apply to every session. A validated skill is one part of working safely. The other part is review: members read Claude's plans and inspect its outputs, including when a shared plugin produced the brief.

**Sequence for the team.** Build the skills, run evals on them, bundle them into a plugin, share it in the marketplace, and keep reviewing plans and outputs in daily use.